Two situations rule out finishing workspace creation programmatically when a company prepares to offer Enterprise Frontier Safeguards (EFS) on Claude Platform. One is a `baa_confirmation_required` result from the Admin API's create request. The other is needing Anthropic's approval of a single user profile covering the entire application. Either one sends the Organization Admin to the Claude Console, which can create the EFS workspace and can request that profile approval. Outside those cases, the Admin API works too.